**Operations plan: before, during and after a `cma-sandboxes` deployment on GKE**

This plan covers a Google Kubernetes Engine (GKE) cluster that hosts Claude Managed Agents (beta) sessions through Anthropic's `cma-sandboxes` Helm chart, one pod per session.

**Before the install**

- Confirm the version. Accepted versions are GKE 1.35, and 1.36.3-gke.1767000 or any later 1.36 version.
- Configure a maintenance exclusion that blocks minor version upgrades.
- Enable the Agent Sandbox add-on, which is how GKE supplies the Agent Sandbox controller. Provide nodes that run gVisor and a network plugin that enforces NetworkPolicy.
- Prepare your own namespace with Restricted Pod Security Standard labels, the dispatcher's TLS certificate, and a Secret that holds the environment ID and environment key.

**While it runs**

Put the exclusion's end date on the team calendar. The exclusion matters because sandboxes can fail after GKE automatically moves the cluster to the next minor version, and it is temporary: its latest possible end is the end of support for the cluster's minor version. Ahead of that date, upgrade the cluster yourself with the steps under "Upgrading a GKE cluster" in the chart's install guide, kept in the `anthropics/anthropic-cli` GitHub repository. Key rotation is described in the same guide.

**When it is retired**

Stop the dispatcher, the chart component that starts session pods, and delete the sandboxes before removing the chart, in the order under "Removal" in the guide. A bare `helm uninstall` deletes the chart's network policies while the sessions' sandboxes go on running without them.